**Briefing for a platform team adopting structured outputs**

This briefing covers what an infrastructure team needs before application developers start using structured outputs, the Claude feature that constrains JSON responses and strict tool inputs (`strict: true` on a tool) to a JSON schema.

**Maturity and reach.** The feature is stable, not beta, on each of these platforms:

- Claude API
- Amazon Bedrock, and Amazon Bedrock (`bedrock-runtime`)
- Claude Platform on AWS
- Claude Models on Google Cloud, Anthropic managed
- Claude Models on Google Cloud, Google managed
- Microsoft Foundry

**What is kept.** Eligibility for zero data retention (ZDR) is qualified. Neither the prompts nor the outputs that Claude generates are stored. One thing is cached: the JSON schema, for up to 24 hours counted from its last use. Strict tool use runs through the same grammar pipeline, so the same terms cover it. Restrictions apply to Covered Models, which a team should check for the models that it plans to call.

**What monitoring may show.** The API compiles a JSON output schema, and during that compilation it can return a 429 or a 529 error. Such an error arrives before Claude runs, so there is no model output to examine. The prescribed handling is to retry later, and a shared client library can treat these two codes that way for requests carrying a JSON output schema.